A QA engineer for a pet-adoption matching site writes test conversations by hand. One fixture includes a made-up block of Claude's reasoning, and the live Claude API refuses it with a 400 `invalid_request_error`:

```text
messages.{i}.content.{j}.thinking.signature: Field required
```

He pastes in an empty string for the signature, and the message changes:

```text
messages.{i}.content.{j}: Invalid `signature` in `thinking` block
```

A thinking block carries a signature from the response that produced it, and nobody can author such a block by hand. The first error means the block has no signature. The second means the signature was sent empty, cut short, or changed.

To build working fixtures, the engineer captures real responses, saves each thinking block with its complete signature, and sends those blocks back as they are.